**We alert on `timeout_error` to catch slow Claude requests. After enabling Resumable Messages, will that alert still see them?**

It will miss the normal case. With Resumable Messages (beta) enabled, a request that hits the server timeout, the limit on how long the API works on one request, ends in a 200 response with `stop_reason: "server_timeout"`. That response sometimes arrives earlier than the timeout value. Count that stop reason if you want to track slow requests. When the response includes a resumption token, continue the turn the same way you would after a `max_tokens` stop. A `timeout_error` response now appears in just two situations: the request has no new output, or the API can't stop it cleanly.